Every call from a real-estate firm's viewing scheduler to Zoom is failing, and agents keep submitting requests. Its product manager asks engineering whether the app must simply show errors until service returns.

For a dependency outage, the fallback matrix in the Zoom plugin's reference "Distributed Meeting Creation and Event Processing with Fallbacks" (anthropics/knowledge-work-plugins) gives opening the circuit breaker as the primary response. A circuit breaker stops calls to a failing dependency for a while; the example `CircuitBreaker` class defaults to a threshold of 5 failures and a cooldown of `15_000` milliseconds. The fallback is to serve a degraded status and queue commands. The example meeting creation command does both when the breaker is open:

```ts
if (!deps.breaker.canCall()) {
  // degraded mode: queue command for delayed processing
  await deps.queue.publish('meeting.create.delayed', input);
  return { accepted: true, mode: 'degraded_queued' };
}
```